The volunteer who built a beekeeping club's question bot has put off one chore for weeks. The bot resends the club's long handbook with every question, and he assumes that avoiding the repeated expense means writing logic to pick which piece of each request gets stored.

The Claude API can make that choice itself. Prompt caching lowers the price of context that repeats across requests, and its simplest form is automatic caching. When a request carries a top-level `cache_control`, the API caches the last cacheable block of that request. With the TypeScript SDK, his change is a single line:

```typescript
const response = await client.messages.create({
  model: "claude-opus-5-6",
  max_tokens: 16000,
  cache_control: { type: "ephemeral" }, // caches the last cacheable block
  system: handbookText,
  messages: [{ role: "user", content: "When should I add a second box?" }],
});
```

He should expect full cost on the first request and a lower price for the cached portion afterward.